**Working with code widgets in Miro through Claude**

Create, delete, get, list items and update are the five operations named in the tools that Claude has for code widgets in Miro. The exact identifiers are `code_widget_create`, `code_widget_delete`, `code_widget_get`, `code_widget_list_items` and `code_widget_update`. They are supplied by the Miro connector, the claude.com marketplace integration that connects Claude to Miro boards.